**Human review of Connectors Directory submissions**

Human review is an additional check that some, but not all, connector submissions to Claude's Connectors Directory receive. Anthropic scans a submitted remote MCP server or MCP App automatically for policy compliance, and for some submissions a person reviews it as well. How long that review takes varies with queue volume. Any feedback from the reviewer shows up in the developer portal at claude.ai/directory/manage, along with the status of the submission.